An engineer joining a music-lessons marketplace is given her own personal Claude API key so that she can run the practice-plan generator locally. The key is scoped to the whole organization, and she wants to know if dropping it into the TypeScript project is all the setup there is.

One more step applies. With the Anthropic TypeScript SDK, a personal key or a service account key that is scoped to the organization must be accompanied by a workspace ID, and that ID goes in the request header named `anthropic-workspace-id`.

The condition depends on the key: it covers those two key types when their scope is the organization. Hers matches, so her requests set the header to the ID of the workspace she is using. The SDK has a per-request option for this, described under "Select a workspace" on the Developer API keys page.